**Preflight checklist before adopting Claude Managed Agents**

Three checks settle whether a project can run on Claude Managed Agents, where an agent is a reusable configuration and a session is a run that references it.

**1. Confirm the release status and platform.** The feature is in beta everywhere that it is offered, and its beta header is `managed-agents-2026-04-01`. Four platforms carry it:

- Claude API
- Amazon Bedrock, where some aspects of agent setup work differently
- Claude Platform on AWS
- Claude Models on Google Cloud (Anthropic managed)

**2. Confirm that the model is supported.** The ID that goes into the agent's `model` field should be one of these twenty:

| Family | Supported IDs |
| --- | --- |
| Fable | `claude-fable-5-2`, `claude-fable-5-1`, `claude-fable-5` |
| Mythos | `claude-mythos-5-2`, `claude-mythos-5-1`, `claude-mythos-5`, `claude-mythos-preview` |
| Opus | `claude-opus-5-6`, `claude-opus-5-5`, `claude-opus-5`, `claude-opus-4-8`, `claude-opus-4-7`, `claude-opus-4-6`, `claude-opus-4-5-20251101` |
| Sonnet | `claude-sonnet-5-6`, `claude-sonnet-5-5`, `claude-sonnet-5`, `claude-sonnet-4-6` |
| Haiku | `claude-haiku-5-5`, `claude-haiku-4-5-20251001` |

Two of the IDs end in a date, `claude-haiku-4-5-20251001` and `claude-opus-4-5-20251101`, so copy them in full.

**3. Understand how data is kept.** Claude Managed Agents is not eligible for zero data retention (ZDR). The single exception is self-hosted Managed Agents under Legacy ZDR. Sessions hold state, and a session's transcript remains in place until you delete it, which makes deletion a step that you perform yourself.